`DELETE /v1/skills/{id}` is the Delete Skill operation in the Claude Platform Skills API. It deletes the skill whose ID appears in the `{id}` segment. With the example ID `skill_abc123`, the request line is:

```
DELETE /v1/skills/skill_abc123
```

Get Skill uses this path too, with the `GET` method. Deleting just one version of a skill goes through another endpoint, `DELETE /v1/skills/{id}/versions/{version}`.